The lifetime of a short-term API key on Claude Platform on AWS, a bearer token generated from AWS credentials, defaults to 12 hours. It is capped at the lesser of three values: the duration you request, the expiry of the AWS credentials used to generate it, and 12 hours. Asking for 24 hours therefore yields at most 12, and credentials that expire sooner shorten the token's life accordingly.